# Launch review Q&A: a claims-intake agent on Claude Managed Agents

A team runs an agent on Claude Opus 5.6 (`claude-opus-5-6`) in Claude Managed Agents sessions on the Claude API. The agent summarizes photos and PDFs attached to insurance claims, many supplied through a `url` source.

**Can the agent catch AI-faked damage photos?**
It should not be given that job. Claude Opus 5.6, like Claude's vision generally, has no way to determine whether an image is AI-generated, and its answer might be wrong if asked. Detection of fake or synthetic images cannot rest on it.

**What about MRIs attached to injury claims?**
General medical images are within what Claude can analyze. Complex diagnostic scans, CTs and MRIs included, are outside its design, and nothing it writes substitutes for professional medical advice or diagnosis.

**May summaries go out unreviewed?**
Interpretations should always be checked, particularly in high-stakes cases. Sensitive image analysis and work that needs perfect precision call for human oversight.

**What if an admin disables URL media during a session?**
With **Allow images and PDFs by URL** turned off on the Claude Console's **Capabilities** page, the agent keeps going without every image or PDF that has a `url` source. Files that arrived before the change are dropped as well. Switching the setting back on restores nothing, so each file must be sent again in a new message. Base64 and `file_id` sources continue to work.

**How should a reviewer handle a summary that misreads a photo?**
Start by confirming that the photo is clear, of high quality and the right way up. Next, try prompt engineering techniques. A problem that survives both can be flagged in claude.ai with thumbs up/down or sent to the support team.